**What limits how much Claude can reference in a Claude Code session**

Messages exchanged with the user, file contents and command outputs all take up room during a Claude Code session, along with other material. Claude can hold and refer to only a limited amount of it. The thing that sets this amount is Claude's context window, one of the agentic concepts Claude Code manages alongside its agentic loop, tools and permissions.